Priyanka, a graduate student, linked her health records to Claude last spring while preparing for knee surgery. She has recovered and now can't remember what she agreed to, or whether that choice was permanent.

With the HealthEx connector, available to Claude Pro, Max, and Ultra users in the United States, the choice is never locked in. She can view, limit, or revoke her permissions at any time.

HealthEx also applies a privacy-first, minimum-necessary access model for every user of the connector. All data access is governed by explicit, task-scoped consent, and data is retrieved only when requested. Priyanka can therefore look over what she granted and then leave it as it is, narrow it, or withdraw it completely.